An office-assistant product built on Claude produces a mix of outputs: charts, web snippets, PDFs, data files and slide decks. Its developer is about to write preview code for each format so that reviewers can inspect eval results.

The full viewer, `build-report.mjs`, in the claude-api skill's build-eval workflow already does this. Each attachment on a result row or trace turn has a `kind`, which decides how it is displayed:

| Kind | Display |
|---|---|
| `image`, `svg` | inline |
| `html` | sandboxed scrollable iframe |
| `pdf` | the browser's native viewer |
| `json`, `text` | a `<pre>` element |
| anything else (`file`: docx, pptx and so on) | download chip |

Every one of these comes with a Hide/Show toggle. Her slide decks will therefore show up as download chips, and her charts will appear on the page. All of this applies to the full viewer only, since `build-report-lite.mjs` renders no attachments.